`client.beta` is where the Anthropic Python SDK exposes most beta features of the Claude API. Beta features exist so that developers can try new functionality and give early feedback. A message request made through this property is written `client.beta.messages.create(...)`, and a particular feature is enabled by adding its beta header to the `betas` field. The example enables context editing.

```python
from anthropic import Anthropic

client = Anthropic()

response = client.beta.messages.create(
    model="claude-opus-5-6",
    max_tokens=1024,
    messages=[{"role": "user", "content": "Hello, Claude"}],
    betas=["context-management-2025-06-27"],
)
```